**How to go from an empty list to a first email with the Humantic AI plugin**

The Humantic AI plugin for Claude includes sales skills, each of which handles one selling task. Four of them cover work that a seller does ahead of and during first contact with a new account. The steps below show one possible order, and the skill descriptions follow the plugin's marketplace listing.

1. **Choose where to spend the week.** Ask "who should I prospect this week". The prospecting skill responds to requests like this with a ranked, short list of accounts and people, and it attaches a specific reason for outreach to each name.

2. **Plan the approach to one account.** The pursuit-plan skill works on a single named target account, before the first touch. Its plan addresses why now, who has to move and the way in. It also lays out the first three touches and says when to walk away.

3. **Study the individual.** Requests such as "who is this person" or "how should I approach them" belong to the buyer-read skill. It works out how that one person communicates, what drives them and how to approach them, ahead of any outreach, call or pitch.

4. **Write the message.** The sales-email skill produces a sales email matched to its recipient. It can write a first-pitch email or rewrite a draft that the seller already has. Later in the exchange, it handles replies, follow-ups after silence, and a single message addressed to several stakeholders.